**Claude Code Security webhook activity types**

`claude_code_security_webhook_created`, `claude_code_security_webhook_updated` and `claude_code_security_webhook_deleted` are Compliance API activity types that record the creation, update and deletion of a Claude Code Security outbound webhook. A fourth type, `claude_code_security_webhook_secret_updated`, is recorded when the HMAC signing secret for such a webhook is rotated. Pass them in `activity_types[]` when calling `GET /v1/compliance/activities`.

```
GET /v1/compliance/activities?activity_types[]=claude_code_security_webhook_secret_updated
```